**Linked billing and the spend controls on each side**

Linked billing (beta), which lets a Claude Platform OAuth app bill Claude API requests to a customer's organization, treats the two parties' spend controls differently:

| Control | Applies to customer-billed requests |
| --- | --- |
| Spend limits you set for your organization and workspaces | No |
| Spend cap the customer set for your app | Yes |
| Customer organization's monthly spend limit | Yes |

Your usage tier's monthly spend cap is a separate control, and reaching it does stop these requests.